**One plugin already in our Claude Tag Bundle wouldn't qualify under today's settings. Will it block my update when I add two more?**

It won't. The Claude Tag API (beta, Claude Enterprise organizations only) checks only added plugins, meaning those the Bundle doesn't already hold. Your existing entry can stay in `plugin_ids` without being rechecked.

The two new plugins are a different matter. If either fails the conditions for adding, Update Bundle Plugins returns `400` with `plugin_not_available`, and nothing from the request is stored, including the plugin that qualified and any removals you made in the same call. Fix or drop the refused plugin and send the list again.

Organizations with restricted changes face a further obstacle: they might be unable to add any plugin at all.